A reorganized memory store, with new insights surfaced, stale entries replaced, and duplicates merged, was the output of a process added to Claude Managed Agents (Anthropic's managed agent harness) on May 6, 2026. Two inputs fed it: the memory store that already existed and past session transcripts. The process was a request-access research preview behind the `dreaming-2026-04-21` beta header, and each one is called a dream.